With a quarterly review approaching, an enterprise account executive has to present a full strategy for her largest customer, and she also wants a rundown of her coming meetings. The Common Room plugin offers two commands for complex workflows like these, which benefit from being invoked explicitly:

```
/generate-account-plan <company>
/weekly-brief [date range]
```

The first takes a company and produces a comprehensive strategic account plan with stakeholder mapping, engagement analysis, opportunities, risks and action items. She would put her customer's name in place of `<company>`.

The second generates a full weekly prep briefing. She may give it a date range; if she leaves the range out, it defaults to the next 7 days. These two commands sit alongside the plugin's ten skills, which are triggered by ordinary conversation instead.